**Exact shape of a file entry in `resources:`? Ruby SDK, creating a Claude Managed Agents session.**

A hash with three keys. `type` is `"file"`, `file_id` is the ID returned by an earlier upload, and `mount_path` says where the file is mounted in the session, for example `"/data.csv"`.

```ruby
require "pathname"

file = client.beta.files.upload(file: Pathname("data.csv"))

session = client.beta.sessions.create(
  agent: agent.id,
  environment_id: environment.id,
  async_tools: {type: "enabled"},
  resources: [
    {type: "file", file_id: file.id, mount_path: "/data.csv"}
  ]
)
```

`resources:` is an array, so the hash goes inside brackets even when it is the only one. Passing it to the beta `sessions.create` call mounts the uploaded file in the new session. The agent and the environment must already exist, since the session refers to both by ID.